"Features of Claude" is the part of the Claude Academy course "Claude with Amazon Bedrock" that comes after Retrieval Augmented Generation and before the Model Context Protocol. It has six lessons: Extended thinking, Image support, PDF support, Citations, Prompt caching and Rules of prompt caching. The quiz on features of Claude comes at the end of the part.